**Glossary for operators of self-hosted Claude Managed Agents on Kubernetes**

**Agent Sandbox controller.** A component that the cluster, running Kubernetes 1.30 or later, must have before the install. Google Kubernetes Engine (GKE) provides it as the Agent Sandbox add-on.

**`cma-environment`.** A Secret in the namespace `cma` that holds the key of the environment `default`. Installing the server chart fills it, and `kubectl -n cma-server logs job/cma-server-environment-default` then prints a single line beginning `filled Secret cma/cma-environment`.

**`cma-sandboxes`.** The Helm chart that runs the dispatcher and the sandbox pods in the namespace `cma`.

**`cma-server`.** The Helm chart, and the namespace of the same name, for the server side. The chart applies the database schema and runs two servers behind a Service. PostgreSQL itself is not part of this chart or of `cma-sandboxes`. The install command is:

```bash
helm install cma-server kubernetes/server/chart --namespace cma-server -f cma-server-values.yaml --wait
```

**`default`.** The environment that the server install creates.

**Dispatcher.** The component that polls the server for work and hands every session a sandbox pod of its own.

**gVisor nodes.** Nodes that run gVisor, which the cluster is required to have. On GKE, they come from a GKE Sandbox node pool.

**NetworkPolicy enforcement.** A requirement on the cluster's network plugin. Dataplane V2 and Calico are the GKE options that meet it.

**Sandbox pod.** The pod assigned to one session.

**Worker.** The part of a sandbox pod that runs the agent's shell and file tools.